**Denoised proteins and isotype controls**

Isotype controls should show low expression, so their means make a useful check on noisy protein measurements. They are found by looking for "isotype" in the names stored in `adata.uns["protein_names"]`, and their mean is computed from the matching column of `adata.obsm['protein_expression']`. For cleaner values, the second item returned by `model.get_normalized_expression(return_mean=True)` holds the denoised proteins. Both suggestions come from the scvi-tools troubleshooting guide in Anthropic's Bio-Research plugin (anthropics/knowledge-work-plugins), in its entry on noisy protein signal in totalVI.